**Inference profile IDs on Amazon Bedrock**

An inference profile ID is the value you pass to call a Claude model on Amazon Bedrock's `bedrock-runtime` endpoint. It consists of a prefix, a period and the base model ID. This one calls Claude Opus 5.6:

```text
global.anthropic.claude-opus-5-6
```

The prefix is `global`, `us`, `eu`, `jp` or `au`, and it sets where AWS routes the request through cross-region inference (CRIS). Models differ in which of these prefixes they take.